**For the Zoom plugin's Hello World Zoom App, `ZOOM_APP_REDIRECT_URI` is just my plain ngrok URL, right?**

Not quite: it needs `/auth` on the end. In the Hello World Zoom App quick start from the Zoom plugin (anthropics/knowledge-work-plugins repository), `ZOOM_APP_REDIRECT_URI` in the `.env` file is the https URL of your ngrok tunnel followed by `/auth`. That path is the route in the example's Express server that handles the OAuth callback, where the authorization code is exchanged for tokens. With the quick start's placeholder host, the line reads:

```ini
ZOOM_APP_REDIRECT_URI=https://abc123.ngrok.io/auth
```

Swap in your own ngrok URL. The quick start has you make this edit after running `ngrok http 3000` and before starting the server with `npm run dev`.